When `git commit` stops with `Please tell me who you are` in a Claude Code self-hosted environment (public beta, Team and Enterprise plans), git has no identity, and the session can't move forward. If you manage git config yourself rather than starting the runner with `--configure-git`, put a name and email into the runner image. The runner leaves them as you set them, so a bot identity of your own is fine. Setting them at system level in the Dockerfile covers any user the runner runs as:

```dockerfile
RUN git config --system user.name "Claude" && \
    git config --system user.email "noreply@anthropic.com"
```